An operations colleague asks the developer of a genealogy app for the exact names of the settings its Java service needs to reach Claude, and which ones may stay blank.

The Anthropic Java SDK sets its credential and base URL through three options. Each can be given as an environment variable, a system property or a builder method:

| Environment variable | System property | Builder method | Default |
| --- | --- | --- | --- |
| `ANTHROPIC_API_KEY` | `anthropic.apiKey` | `apiKey()` | None |
| `ANTHROPIC_AUTH_TOKEN` | `anthropic.authToken` | `authToken()` | None |
| `ANTHROPIC_BASE_URL` | `anthropic.baseUrl` | `baseUrl()` | `"https://api.anthropic.com"` |

The base URL is the one option with a default, so the colleague can leave `ANTHROPIC_BASE_URL` unset to reach the standard address. Neither credential option has a fallback value. Once the variables are exported, this line configures the client from them:

```java
AnthropicClient client = AnthropicOkHttpClient.fromEnv();
```